**Design note: showing the reasoning behind borderline routing decisions**

Support tickets often fit more than one team. The Claude Cookbook recipe "Basic workflows" (December 19, 2024) demonstrates routing in Python by analyzing a ticket's content and passing it to one of four team prompts: "billing", "technical", "account" or "product". It is sample code that demonstrates the concept, not production code, and its handling of ambiguous tickets is worth studying.

The `route` function asks the model to explain its reasoning before it names a team, and then prints both. This excerpt shows the step, where `llm_call` and `extract_xml` are helpers imported from `util`:

```python
route_response = llm_call(selector_prompt)
reasoning = extract_xml(route_response, "reasoning")
route_key = extract_xml(route_response, "selection").strip().lower()

print("Routing Analysis:")
print(reasoning)
print(f"\nSelected route: {route_key}")
```

Earlier in the function, the available routes are printed as well. All of this appears before the specialized prompt's response comes back, which leaves a visible record of the decision for every ticket.

Two tickets in the published sample output sat on a boundary, and the printed analysis showed how each was settled.

The first was an urgent complaint about an "invalid password" error at login. "Technical" was a plausible choice, and the model's reasoning admitted that technical aspects might be involved. It chose "account" because restoring access was the primary concern.

The second questioned a $49.99 card charge from a customer who expected the $29.99 plan. The mention of a plan brushed against account matters, but the model identified charges and payment processing as the core issue and chose "billing".